**Q: A tester ticked off a few items in my MCP App, and when the app loaded again in Claude the ticks were gone. I assumed Claude would hold on to my app's state. What happened?**

That assumption is the cause. When an MCP App, the interactive interface your server provides inside a Claude conversation, loads again, it starts from your HTML. The ticks existed only in the running page, so the fresh load began without them. Anything your app needs to keep has to be stored on your server. For your checklist, record each completed item on your server when the user marks it, so the saved state is there for the app on a later load.